**Upgrading a tool whose folder name changes**

Viktor's packaging puts each release of an SSH program in a profile folder that is named after its version. After an upgrade he corrects the path in the registry, yet some open copies of Claude Desktop carry on with the old program.

His Windows devices use a per-user OpenSSH client, set through an `sshClientPath` that starts with `%LOCALAPPDATA%\` (Claude Desktop 4.4212.0 or later). After that path is changed or removed, users must quit and reopen Claude Desktop, because a running app can keep using the old client.

Since the folder name contains a version number, Viktor changes the path in machine policy (`HKLM\SOFTWARE\Policies\Claude`) and in the bootstrap server's response together at each upgrade. Claude Desktop accepts the bootstrap value only if it matches machine policy character for character.